**What a custom per-edit rule needs to say**

A custom rule for Claude Code's per-edit security check states what to match, what to tell Claude, and what the rule is called. For the match, choose between a list of literal strings (`substrings`) and a Python regular expression tested on the edited content (`regex`). The message added to Claude's context, at most 1 KB, goes in `reminder`. The identifier that the warning displays goes in `rule_name`.

```yaml
patterns:
  - rule_name: internal_api_key
    substrings: ["sk_live_", "AKIA"]
    reminder: "Hardcoded API key prefix. Load credentials from the secret manager."
```

The security-guidance plugin reads such rules from `.claude/security-patterns.yaml`.